**What's the practical difference between archiving and deleting in Claude Managed Agents vaults? Both seem to get rid of the token.**

The difference is whether a record survives. In vaults (beta, header `managed-agents-2026-04-01`), which hold each end user's third-party credentials, archiving purges the secrets and leaves the records in place for auditing. Deleting a vault or a credential is a hard delete, and the record is not retained. So pick archive whenever you need an audit trail, and delete only when you have no use for the record afterward. The two archive endpoints are:

```
POST /v1/vaults/{id}/archive
POST /v1/vaults/{id}/credentials/{cred_id}/archive
```

The first also cascades to all of the vault's credentials. Archived records show up in lists only with `include_archived=true`.